A web agency looks after two client sites, a PHP storefront and a Ruby booking system. Both are getting an FAQ helper built on Claude Opus 4.6 through Amazon Bedrock, and the lead developer needs the dependency lines for each project.

On the `bedrock-runtime` endpoint, each language pairs the Anthropic SDK with an AWS package. For PHP, Composer installs both at once:

```bash
composer require "anthropic-ai/sdk:<1.0" aws/aws-sdk-php
```

For Ruby, two gems go in the Gemfile:

```bash
# Gemfile
gem "anthropic", "~> 1.0"
gem "aws-sdk-bedrockruntime"
```

The constraints `<1.0` and `~> 1.0` select the last major version of each SDK before API version `2026-10-21`. Claude models numbered 4.6 or lower don't support that API version on Bedrock, and sending it to them can produce a 400 error.